Web domain restrictions, the `allowed_domains` and `blocked_domains` lists for Claude's `web_search` and `web_fetch` tools, work through two APIs on three platforms: the Claude API, Claude Platform on AWS, and Claude Models on Google Cloud (Anthropic managed). On each of them, the feature is Available through the Messages API and in Beta through Managed Agents. Both routes support all models.